**Choosing plugin sources for a URL-hosted Claude Code marketplace**

Only one file reaches the user when a Claude Code marketplace is added by its bare `marketplace.json` URL: the catalog. Each `plugins` entry should therefore point at something independently fetchable, for instance a `github` repository or an `archive` URL. Operators who prefer relative paths like `./plugins/formatter` can host the marketplace in a git repository, which Claude Code clones in full. Leaving a relative `source` in a URL-hosted catalog makes that plugin's install fail with `its marketplace entry path does not stay inside the marketplace directory`.